# Timeline of a Bonded Hardware Buddy Device

Hardware Buddy is the Bluetooth LE API through which the Claude desktop apps for macOS and Windows connect to maker devices. This timeline follows one device from its firmware to the moment when it is forgotten.

**1. At build time.** The maker follows the protocol reference's recommendation to require LE Secure Connections bonding. The Nordic UART Service (NUS) characteristics and the TX CCCD (the client characteristic configuration descriptor on the device-to-desktop characteristic) are marked encrypted-only, and the device advertises DisplayOnly IO capability.

**2. Before connecting.** The user turns on developer mode with **Help → Troubleshooting → Enable Developer Mode**, because the BLE API is only available in that mode. The API is intended for makers and developers and isn't an officially supported product feature.

**3. At the first GATT access.** The operating system starts pairing. A 6-digit passkey appears on the device, and the desktop prompts the user to supply it. AES-CCM encryption covers the link from then on.

**4. On later reconnects.** No passkey prompt appears, since the stored long-term key (LTK) is reused.

**5. When the user clicks Forget.** The desktop sends an unpair command. The device erases its stored bonds and acks the command as it would any other:

```
desktop:  {"cmd":"unpair"}
device:   {"ack":"unpair","ok":true}
```

**6. At the next pairing.** Because the old bonds are gone, the device shows a fresh passkey.